Diego is designing a Model Context Protocol (MCP) server for a code hosting workflow. It must ask users for two things, a username and a password for an outside service, and he is unsure whether both can be requested the same way.

They call for different modes of elicitation, the MCP capability that lets a server ask the user for input. MCP proposal SEP-1036 (2025-07-22) defines two. Form mode is in-band: the server requests structured data, with optional JSON schemas to validate the response. It is the existing capability, to which the proposal gives a name. URL mode is out-of-band: the server directs the user to an external URL for sensitive interactions that must not pass through the MCP client. Diego uses `mode: "form"` for the username and `mode: "url"` for the password. The current MCP specification overrides this Final proposal where they differ.